# A tour of the client object in the Anthropic Java SDK

Most work with the Claude API from Java starts at an `AnthropicClient`, created with `AnthropicOkHttpClient.fromEnv()`. Four paths lead from that object to batches, files and response metadata.

**Batches.** Support for batch processing, also called message batches, lives under the namespace `client.messages().batches()`.

**Uploads.** `client.files().upload(params)` takes a `FileUploadParams` and returns a `FileMetadata`. Both classes belong to `com.anthropic.models.files`. The file itself travels in a `com.anthropic.core.MultipartField`:

```java
FileUploadParams params = FileUploadParams.builder()
    .file(
        MultipartField.<InputStream>builder()
            .value(Files.newInputStream(Paths.get("/path/to/file.pdf")))
            .contentType("application/pdf")
            .build()
    )
    .build();

FileMetadata fileMetadata = client.files().upload(params);
```

**Downloads.** Some API responses aren't necessarily parsed as JSON, and the methods for them return a binary response of type `com.anthropic.core.http.HttpResponse`. A file download is one of them. Opening it in try-with-resources and copying its body writes the content to disk:

```java
try (HttpResponse response = client.files().download("file_abc123")) {
    Files.copy(
        response.body(),
        Paths.get(path),
        StandardCopyOption.REPLACE_EXISTING
    );
} catch (Exception e) {
    throw new RuntimeException(e);
}
```

**Raw responses.** Inserting `withRawResponse()` before `create` changes the return type to `HttpResponseFor<Message>`, another class in `com.anthropic.core.http`. Its `requestId()` method yields the `request-id` response header as an `Optional<String>`, which is the identifier to quote when you report a request to Anthropic. In this call, `messageParams` holds the message request:

```java
HttpResponseFor<Message> message = client.messages().withRawResponse().create(messageParams);
Optional<String> requestId = message.requestId();
```